**Q: Do I paste the file ID into my prompt text so that Claude reads the stored PDF? Using C# and `claude-opus-5-6`.**

The ID goes in a content block of its own rather than in the prompt string. With Anthropic's C# SDK, set the user message's `Content` to a `List<ContentBlockParam>` that holds a `DocumentBlockParam` pointing at the file and a `TextBlockParam` with your instruction. Below, `meta` is the `FileMetadata` that `client.Files.Upload` returned.

```csharp
var message = await client.Messages.Create(new MessageCreateParams
{
    Model = "claude-opus-5-6",
    MaxTokens = 1024,
    Messages =
    [
        new UserMessageParam
        {
            Content = new List<ContentBlockParam>
            {
                new DocumentBlockParam { Source = new FileDocumentSource { FileID = meta.ID } },
                new TextBlockParam { Text = "Summarize this document." },
            },
        },
    ],
});
```

`FileDocumentSource` ties the document block to the Files API upload through its `FileID` property. The Files API is out of beta, so use SDK 12.41.0 or later with no beta header. If the referenced file has expired, the message fails.